# Design note: installing plugins from a Claude Code setup script

Our setup script installs a plugin named `deploy-helper` from a marketplace named `team-tools`, which every developer has already added. The first draft ran:

```bash
claude plugin install deploy-helper
```

Given only a name, `claude plugin install` reads the cached catalogs, the local copies of each marketplace's listing, and refreshes none of them. A plugin published after a developer's last refresh isn't in that copy. Typing the bare name into `/plugin install` helps only partly, as it refreshes after a failed lookup and touches only marketplaces with auto-update on.

The script now names the marketplace:

```bash
claude plugin install deploy-helper@team-tools
```

This form refreshes `team-tools` ahead of the lookup, including on machines where its auto-update is off or `DISABLE_AUTOUPDATER` is set. A failed refresh isn't fatal: the command reports `marketplace not refreshed` and installs from the cached catalog.

**Known gaps.** No refresh happens when `CLAUDE_CODE_DISABLE_NONESSENTIAL_TRAFFIC` is set, when the marketplace was refreshed in the last 30 seconds, when a seed directory supplies it, when it's defined inline with a `settings` source, or when it was added from a local `file` or `directory` source. Where managed settings block the marketplace, the refresh is skipped and the install is refused.

**Plugin maintainers.** They add the marketplace from a local path. A relative-path plugin there loads in place, picking up its current source files at each session start whatever its version string says.